**Q: My Bedrock agent's `default_config` says one thing about enabling tools and the `write` config says another. Which wins?**

The tool's own setting wins. In the Anthropic Terraform provider's `anthropic_beta_bedrock_agent` resource, the `web_search` and `write` configs under `tools.agent_toolset_20260401.configs` each have an optional Boolean attribute, `enabled`. It sets whether that tool is enabled and available to Claude, and it overrides the `default_config` setting, which decides whether tools are enabled by default.

```terraform
write = {
  enabled = false
}
```

This fragment makes the `write` tool unavailable to Claude even when `default_config` enables tools. The override works in the other direction as well: `enabled = true` in the `web_search` config makes web search available when `default_config` has tools disabled.